**Two places where environment variables appear in the Zoom plugin for Claude**

The partner-built Zoom plugin in anthropics/knowledge-work-plugins is a Claude plugin for planning, building and debugging Zoom integrations. Environment variables come up in it at two levels: the plugin's README and its `zoom-cobrowse-sdk` skill.

*The plugin level.* The plugin bundles Zoom MCP connectors, which are defined in `.mcp.json`. Before using the bundled MCP servers, a user exports bearer tokens for the Zoom surfaces that Claude should use:

```bash
export ZOOM_MCP_ACCESS_TOKEN="your_zoom_user_oauth_access_token"
export ZOOM_DOCS_MCP_ACCESS_TOKEN="your_zoom_docs_mcp_access_token"
export ZOOM_WHITEBOARD_MCP_ACCESS_TOKEN="your_zoom_user_oauth_access_token"
```

*The skill level.* The `zoom-cobrowse-sdk` skill is background reference for the Zoom Cobrowse SDK, used for collaborative browsing on the web, and its front matter sets `user-invocable: false`. Its triggers include "cobrowse", "co-browse", "agent assist" and "customer support screen share". Under its Environment Variables heading, the skill does not list keys inline. It refers the reader to `references/environment-variables.md`, which gives the standardized keys for a `.env` file and tells where to find the value for each one.

| | Plugin README | `zoom-cobrowse-sdk` skill |
|---|---|---|
| Subject | Bearer tokens for the bundled MCP servers | Standardized `.env` keys and where their values come from |
| How it is presented | Three `export` lines shown directly | A link to `references/environment-variables.md` |

Initialization settings for the Cobrowse SDK have their own file in the skill, `references/settings-reference.md`, which documents options such as `piiMask`, `remoteAssist` and `allowCustomerAnnotation`.